**`user.interrupt` during a budget pause**

`user.interrupt` normally interrupts a Claude Managed Agents agent while it is running, and the event is echoed back on the stream. It behaves differently when the session is paused because it reached its budget. In that state the platform accepts the event and then ignores it, so it has no effect on the session. It also never appears on the event stream, which means no echo will confirm it.